An online furniture shop wants an agent to compile a supplier price list. The developer keeps opening the result, spotting gaps and typing "try again". Claude Managed Agents has a kickoff (a way of starting a session's work) that fits: an outcome. It is the default when the job yields one checkable deliverable, such as an artifact, a report, a PR or a dataset. The harness grades the work against a rubric and iterates on it.

The developer's part is writing that rubric. Criteria should be explicit and independently gradeable. "A good report" gives the grader nothing to check, whereas "a CSV with a numeric `price` column per SKU" can be tested on its own. Having no rubric yet is no reason to skip an outcome: a starter rubric can be drafted from the job description and tuned later.